**Q: I love trying new MCP servers and have a big pile configured. Each one seems harmless, so does the count matter?**

It matters, because the servers aren't independent of each other. Every Model Context Protocol server you have configured shares the same model context. One malicious server can therefore influence how the agent uses the tools of all the rest, and each addition widens the surface that the others are exposed to. Judging servers one at a time misses this cumulative effect. Keep the roster small: open your client's MCP configuration and remove whatever you no longer use. A reasonable default is to run a few servers, skim their tool descriptions once, and use a client that prompts again when a tool definition changes.